A research editor compares two weekly recaps and finds that a well-known startup has disappeared from one of them, with nothing saying why. The funding-digest skill in the S&P Global plugin, from Anthropic's anthropics/financial-services repository, describes a likely cause. According to the skill, S&P Global's identifier system resolves company names to legal entities. That works well for most companies, but it has known failure modes that cause empty results.

An empty result can pass for "no deals", so the loss is silent. To avoid this, the skill sets entity-resolution rules to apply throughout the workflow. Among them: check every name with `get_info_from_identifiers` before any funding query, never trust an empty result without a fallback, skip subsidiaries in funding queries, and use `get_rounds_of_funding_from_identifiers` as the primary data source.